The GrowSurf plugin's page in the Claude marketplace carries a warning about trust. It reads: "Only use plugins from developers you trust. Anthropic does not control which tools developers make available and cannot verify that they will work as intended or that they won’t change." The notice follows the list of tools that the plugin offers for GrowSurf referral and affiliate programs.